**Q: CI wants a changelog entry on my anthropic-sdk-typescript PR. I just add a line to `CHANGELOG.md`, don't I?**

Not where `.version-manifest.json` exists. In that case, the repository's `CLAUDE.md` contributor guide says every PR adds an entry or carries the `skip-changelog` label, and CI fails it otherwise. An entry is a new file in `.changelog/` under any name, such as `close-socket.md`, whose first line is a Conventional Commits subject:

```
fix(client): close the socket on timeout
```

Anything more that users need, such as migration notes, goes in an optional body: a blank line, then any Markdown. A footer in that body has no effect, so only a `!` marks an entry as breaking. Release automation moves entries into `CHANGELOG.md`, so you don't edit that file by hand.